# Splitting plugin cleanup into a read job and a write job

The Plugins API, available to Claude Enterprise organizations with an Enterprise Admin API key, puts three operations on `/v1/organizations/plugins/{plugin_id}`. `GET` returns the plugin and requires `read:plugins`. `POST`, which changes the version members are served, and `DELETE`, which removes the plugin, both require `write:plugins`. In the Python SDK they are `retrieve`, `update` and `delete` on `client.organization.plugins`. A cleanup process can therefore gather its evidence with read access and use write access only for the last step.

**The read job** looks up a candidate:

```python
client = anthropic.Anthropic()

plugin = client.organization.plugins.retrieve("plugin_01Hq3vX8kZcN2mB7pR4tY9wL")

print(f"id: {plugin.id}")
print(f"name: {plugin.name}")
```

It then examines authorship. The plugin's `created_by` must be an `api_actor` whose `api_key_id` belongs to your pipeline, and the same must be true of every version on every page of `GET /v1/organizations/plugins/{plugin_id}/versions`. One other value anywhere, `null` included, disqualifies the plugin from automatic deletion. The inventory also holds what members and administrators add in claude.ai, and a delete takes their plugins, or their versions of your plugin, away permanently.

**The write job** handles only candidates that passed:

```python
deleted_plugin = client.organization.plugins.delete("plugin_01Hq3vX8kZcN2mB7pR4tY9wL")
print(f"plugin_id: {deleted_plugin.plugin_id}")
```

The reply has `"type": "plugin_deleted"` and carries the ID in both `plugin_id` and `id`. By then members are no longer served the plugin, and no read returns it, its versions or their files. Nothing restores it, and there is no way to remove only one version. If the plugin's marketplace is synchronized from Git, the write job receives `400`; remove the plugin from the repository, or remove the marketplace in claude.ai.